The launch-your-agent skill from Anthropic maps three further memory answers to Claude Managed Agents setups. Reference material the agent should always consult but never change goes in a second memory store set to `read_only`, which the skill calls "cheap insurance against prompt-injection poisoning". Per-customer memory uses one store per end user or customer, attached per session and paired with a vault (credential store) per user. A worry that memory will get messy over time becomes a roadmap note for Dreams consolidation, which is a research preview.